An event from a Claude Code channel reaches Claude wrapped in a `<channel>` tag, for example `<channel path="/" method="POST">`. The tag's attributes come from the keys of `meta`, and its body comes from `content`. A TypeScript channel server sets both in the `params` of a call on its MCP `Server` instance:

```ts
await mcp.notification({ method: 'notifications/claude/channel', params: { content: body, meta: { path: '/', method: 'POST' } } })
```

The method name for these events is `notifications/claude/channel`. This research preview feature needs explicit enablement on Team and Enterprise plans.